**Decision guide: what inventory-planner does when something is missing**

The inventory-planner skill in Anthropic's small-business plugin plans reorders from sales and stock data. Its instructions to Claude cover four kinds of gap.

**Is there enough history to judge an item?**
If not, Claude reports the item by SKU as having too little history. It may not make up a sales velocity, a lead time or a stockout date to fill the space.

**Is there at least a year of sales history?**
If so, Claude adjusts for seasonality by comparing the coming period with the same period last year. If not, Claude says the history is short, leaves the numbers unadjusted and asks the owner. The skill treats a multiplier drawn from something like nine months of data as a guess, and it holds that owners know their season better than a short history does.

**Does a shared voice profile exist for the owner?**
If so, the vendor email is drafted in the owner's voice according to that profile. If not, Claude asks for three emails the owner has already sent a supplier. Should the owner decline, the email is written plain and neutral, and Claude says it is not in their voice. No personality is invented for the vendor relationship.

**Is the owner's tool connected and listed?**
If not, Claude offers the `build-connector` skill, because the named connectors are tested paths and not a limit. That skill looks in the connector directory first and falls back to Zapier, never hand-building against a raw API. The connected tool then joins as an optional connector under the same approval gates.